# Anatomy of a FHIR Search Response in the fhir-developer Skill

The fhir-developer skill, part of Anthropic's Claude for Healthcare plugin in the GitHub repository anthropics/healthcare, covers FHIR API development. Its pagination reference opens with a firm rule: "All search results MUST support pagination." Pagination means delivering results one page at a time, and the reference says to return them as a Bundle with navigation links.

A Bundle is the resource that wraps a page of results. For a search it carries `"resourceType": "Bundle"` and `"type": "searchset"`, followed by a `total` count, a `link` array and an `entry` array:

```json
{
  "resourceType": "Bundle",
  "type": "searchset",
  "total": 150,
  "link": [
    {
      "relation": "self",
      "url": "https://fhir.example.org/Patient?name=Smith&_count=10"
    },
    {
      "relation": "next",
      "url": "https://fhir.example.org/Patient?name=Smith&_count=10&_offset=10"
    }
  ],
  "entry": [
    {
      "fullUrl": "https://fhir.example.org/Patient/123",
      "resource": { "resourceType": "Patient", "id": "123" },
      "search": { "mode": "match" }
    }
  ]
}
```

The results themselves sit in `entry`. Each item there has three parts: a `fullUrl`, the `resource` itself (here a Patient with id `123`), and `"search": {"mode": "match"}`.

Navigation sits in `link`, where every object pairs a `relation` with a `url`. The reference lists five relations. The `self` relation holds the URL of the current page, and `first` and `last` lead to the first and last pages. The other two are conditional: `previous` points to the preceding page if the response is not on the first page, and `next` points to the following page if more results exist.

Claude for Healthcare is experimental. It is provided as-is for evaluation against test or sandbox systems and is not validated for clinical use.